Counting rows is how a city transit agency's reporting script guesses that it has every Claude course record: it requests a batch, then looks for a page number to increase and finds none.

The Admin API's Claude Academy enrollments endpoint pages with a value that each response supplies. A response includes `next_page`, and the following request sends that value as the `page` parameter, with the same filters and order as before:

```
GET /v1/organizations/academy/enrollments?order_by=updated_at&order=asc&limit=1000
GET /v1/organizations/academy/enrollments?order_by=updated_at&order=asc&limit=1000&page=<next_page value>
```

The second request repeats `order_by` and `order`, and it would repeat any `updated_at` filter as well. The script keeps looping until a response has `next_page` set to `null`, which marks the last page. A page holds 20 enrollments by default and up to 1,000 with `limit`.